Grouping records by branch leaves a moving company's developer with a large "unassigned" pile. The rows came from the Compliance API Activity Feed, read with the parent organization's key, and their `organization_id` is `null`.

Such rows can be account-level activities, which belong to a member's account and not to one organization. Alongside email-link sign-ins, social sign-ins, and sign-outs, the group contains:

- `account_deleted`
- `trusted_device_enrolled`, `trusted_device_credential_rotated`, `trusted_device_revoked`
- `step_up_authentication_succeeded`, `step_up_authentication_failed`, `step_up_credential_enrolled`
- `claude_user_settings_updated`

The feed records them only for members whose email domain the parent organization has verified. The last type needs a check on each record: a `claude_user_settings_updated` activity that does carry an `organization_id` belongs to that organization, and the account-level rules don't cover it. The developer files those under their branch and shows the rest per member.